A rule's `target` names the service account that tokens minted through a Workload Identity Federation (WIF) federation rule act as on Claude Platform. When the rule has `oauth_scope: org:admin`, the target is constrained: that service account's `organization_role` must be `admin`. Such a rule is created or modified in the Claude Console, because OAuth callers of the Admin API are limited to rules scoped `workspace:developer` or `workspace:inference`.